**"You've hit your session limit · resets 3:45pm". What is this, and can I just resend?**

Resending won't help. Subscription plans come with a rolling usage allowance, and this message means part of it has run out. Claude Code blocks further requests until the reset time printed in the message. Depending on which allowance you exhausted, you see one of these:

```text
You've hit your session limit · resets 3:45pm
You've hit your weekly limit · resets Mon 12:00am
You've hit your Opus limit · resets 3:45pm
You've hit your Sonnet limit · resets 3:45pm
```

The session and weekly limits cover all models. The Opus and Sonnet limits each cover only requests to that model family.